A wealth advisor is preparing for a client call about a stock and wants to be sure the results summary in front of him covers the newest report. He wonders what routine would establish that.

Anthropic's anthropics/financial-services repository gives one in the workflow of the earnings-analysis skill, inside the earnings-reviewer plugin. It tells Claude to follow four mandatory steps to find the latest earnings release.

First, write down today's date explicitly as month, day and year, for example "Today is October 29, 2024." Second, search for "latest earnings," by web search or on the company's investor relations site. Third, verify the release date by calculating whether it falls within the last 3 months. Fourth, identify the quarter by reading the headline and the release date on the document itself, checking that both the quarter name and the date are recent.